**Alpha channel mode in the Zoom Windows Meeting SDK**

Alpha channel mode is a Zoom Windows Meeting SDK feature that supplies a mask for removing participant backgrounds from video. The Zoom plugin's raw video capture guide describes it as useful for rendering meeting participants in custom virtual environments. Two requirements apply. The user enabling it must be the meeting host and hold a raw streaming token, and the mode is used together with raw data capture.